**Q: Who runs the MCP group on tool annotations, and where do they chat?**

Two facilitators lead the MCP Tool Annotations Interest Group under its initial charter of 2026-04-20: Sam Morrow of GitHub (GitHub handle @SamMorrowDrums) and Robert Reichel of OpenAI (GitHub handle @rreichel3). Both are listed with the term "Initial". The group's channel on Discord is #tool-annotations-ig. The charter also lists a discussion meeting for sharing use cases, reviewing annotations and open Q&A, but its frequency and duration were still marked TBD at that date, so no fixed meeting schedule for this Model Context Protocol group had been set.